**Q: One applicant was referred by my foreman, and another applied to us last year too. Does Claude treat them like everyone else?**

The hiring-screener skill in Anthropic's Small Business plugin lists both as special cases. For an internal or referred candidate, like the one your foreman sent, it tells Claude to ask you before drafting anything, because the owner may want to make that call personally.

With the repeat applicant, the instruction is to note that the person applied before. The skill's reasoning is that someone applying a second time is showing real interest, and the owner will want to know about it.